**Q: We only just opened our HubSpot account and haven't added anybody yet. What happens when the Small Business plugin's setup tries to rank our leads?**

Anthropic's smb-onboard skill has Claude check for this before running `lead-triage`, the recipe that ranks who to call back first. Claude is told to count contacts with one `search_crm_objects` call, using limit 1 and reading the `total` value. A total of zero means the recipe would rank an empty list. In that case Claude should say so in one line and offer `manage_onboarding` with the action `SET_GOAL`, which starts HubSpot's own setup. The recipe then runs only once contacts exist in the portal. If you prefer, it can run on a lead list that you paste in.